**What is Cox Communications adding next to its Claude-based sales agent?**

Anthropic's June 29, 2026 case study on Cox Communications describes new capabilities in development for SAMI, the sales agent that runs on Claude through Amazon Bedrock. A seller would dictate notes between customer visits, and the system would enrich the sales opportunity and update Salesforce from them. At the time of the case study, that dictation work was still being developed.

SAMI belongs to a family of marketing and sales agents that Cox named "ami," French for friend. The suite also extends past the sale itself: it helps order-fulfillment specialists organize and execute their work.